An organization on a Claude Team or Enterprise plan that wants MCP servers to give Claude task instructions along with their tools can enable that capability itself. At general availability the default for those two plans was off. The instructions in question are known as skills, and the capability the organization would be turning on is Skills over MCP.